**I wrote my own polling loop instead of using the worker helpers. My liveness alert keeps firing because the platform counts zero workers. What am I missing?**

Most likely the `Anthropic-Worker-ID` header. The `workers_polling` field in the Managed Agents (beta) work queue stats reports workers that polled in the last 30 seconds, and it includes only those that send this header when they poll for work. Add it to your poll requests. If your worker uses an environment key, also confirm that `ANTHROPIC_ENVIRONMENT_KEY` and `ANTHROPIC_ENVIRONMENT_ID` are both set on the worker host. Check each case that applies to you, since a hand-written worker with an environment key falls under both.